An architecture firm's floor-plan checker hands each agent job to a new container that works for many minutes and sends the stop call itself when finished. During review, a colleague asks whether the launcher also signals a stop when its loop ends.

It does unless told otherwise. The launcher is the mid-level work poller for Claude Managed Agents (beta), which yields work items for a self-hosted environment. Its `auto_stop` option posts a stop signal after the iterator exits. When the launched container owns the stop call, as here, the orchestrator turns that option off.

Python:

```python
client.beta.environments.work.poller(
    environment_id=environment_id,
    environment_key=environment_key,
    auto_stop=False,
)
```

In the Go SDK, the setting is a field of `environments.WorkPollerOptions`:

```go
AutoStop: param.NewOpt(false)
```

The same setting fits code that passes claimed items to `handle_item()`, since that method force-stops the item itself.